Part III, "Debrief," of the end-to-end 4D workflow exercise in Claude Academy's AI Fluency for K-12 Educators course takes place in the educator's own notes once the output is complete. The educator reflects on how Delegation, Description, Discernment, and Diligence each played out and where they looped back or changed course. They also consider which note-taking question from Part II, the run of the full workflow, they wrote the most about and which felt hardest. The answers show where their instincts are strongest and where they have room to grow.